Olu maintains a Windows meeting client for a community radio station. His license check came back with something other than success, and he is deciding whether the program should shut down on the spot or carry on.

The Zoom plugin's Custom UI Video Rendering example for the Zoom Meeting SDK on Windows, in Anthropic's knowledge-work-plugins repository, carries on. It treats the call to `HasLicense()` on the Custom UI manager, `pCustomUIMgr`, as optional. If the result differs from `SDKERR_SUCCESS`, the app prints a warning with the returned value and does not abort.

```cpp
// Optional: check license (log warning, don't abort)
err = pCustomUIMgr->HasLicense();
if (err != SDKERR_SUCCESS) {
    std::cout << "WARNING: HasLicense returned " << err << std::endl;
}
```

After this block, the example goes on to register its event listener and create the video container. Following that pattern, Olu would log the code he received and let setup continue.